Every so often, a car-repair assistant for independent garages writes its entire system prompt, a long workshop manual, to the prompt cache again. Nobody edited the manual. The rewrites happen on the same turns where old conversation gets condensed.

The cause is how threshold compaction interacts with prompt caching in the Claude Messages API. Threshold compaction (beta, header `compact-2026-01-12`) replaces older context with a summary when input tokens reach a trigger. That summary is fresh content, so it has to be written to the cache. If the request has no additional cache breakpoints, the cached system prompt is invalidated as well, and it gets re-cached together with the summary.

The fix is a `cache_control` breakpoint, `{"type": "ephemeral"}`, at the end of the system prompt. The manual is then cached apart from the conversation, and a compaction writes only the summary.